**Invalid address, as telemetry destinations define it**

An invalid address, for a Claude API telemetry destination (an OpenTelemetry endpoint that receives an organization's spans), means one of two things. Either the DNS answer says that the endpoint's hostname doesn't exist or has no address, or the address isn't publicly routable or is reserved, for example loopback, link-local, private-network or cloud-metadata. The API doesn't connect to such an address. It retries the delivery a bounded number of times, as it does after a timeout. A timeout or server failure of the DNS lookup counts as a temporary DNS failure instead.